Owners of a Shopify shop get one extra deliverable when Claude redesigns their store through a particular marketplace plugin: a section file, supplied alongside the finished HTML page that the plugin produces for every redesign. The plugin that adds this Shopify section file is Website Redesign & Landing Page Design, listed in the Claude marketplace on claude.com.